**The MCP Apps skills**

The MCP Apps skills guide an AI coding agent through developing an MCP App, which is interactive UI that an MCP server renders inside a Claude conversation. They are published in the `plugins/mcp-apps` folder of the modelcontextprotocol/ext-apps repository on GitHub. The skills work in any agent that supports the Agent Skills standard, and Claude Code is one such agent.